# `input_transformations` after a `"drop_block"` request

`input_transformations` is the array in which the Claude API names every thinking block it dropped. It fills when a request sets `thinking.block_binding.prefix_mismatch_behavior` to `"drop_block"` (beta header `thinking-binding-controls-2026-08-01`) and contains blocks that fail the prefix check, the test of content before each block. Such a request succeeds. Each following request with the setting drops those invalid blocks again, whereas thinking that Claude produces after the change is kept from then on.